**Q: I maintain a service that uses Anthropic's Python SDK, pinned at 1.17.0. I noticed the releases jump straight to 2.0.0. What was the major version for?**

Version 2.0.0 of the Anthropic Python SDK (anthropic-sdk-python), released on 2026-10-21, added support for the new API version 2026-10-21. That change was listed as a breaking change, and it was the only item marked as breaking in the release. The release directly before it was 1.17.0, from 2026-10-20, so your pin is the last 1.x version before the jump. The date 2026-10-21 does double duty here: it is both the day the SDK shipped and the name of the API version it began supporting.